Hotels in one chain buy cloud services separately, some from Amazon, some from Google, some from Microsoft. A vendor selling them a bot that operates an old front-desk program by screen and mouse wants to know where Claude Haiku 5.5 can run and why its first test returned a 400 error.

At launch on October 7, 2026, Claude Haiku 5.5 was available on the Claude API, Claude in Amazon Bedrock, Claude Platform on AWS, Claude Models on Google Cloud (Google managed), and Claude in Microsoft Foundry.

The 400 error came from the computer use tool version in the request. Claude Haiku 5.5 rejects `computer_20250124`, and the replacement depends on the platform:

- Amazon Bedrock: `computer_20251124`
- Claude API and Google Cloud: the `computer_toolset_20260801` toolset

The vendor selects the identifier per deployment.